Stitch counts and yarn preferences live in memory stores for a knitting-pattern app, whose Python launcher starts a container for each agent session. The developer considers caching all incoming credentials in one place that every container can read.

In a self-hosted Claude Managed Agents environment, each work item carries a `secret` field. It is the credential for one session, and the worker inside the container uses it, including for memory stores. The launcher hands it over under a fixed variable name:

```python
container_env["ANTHROPIC_WORK_SECRET"] = work.secret
```

A shared cache breaks the rule for this value: it goes only into the sandbox that serves that session, and it is never written to a log, so debug output of `container_env` has to leave it out. The worker runs on the secret alone with Python SDK 1.5.0 or later, and `ANTHROPIC_ENVIRONMENT_KEY` stays outside the container.